# Engineering log: three surprises while scripting a Plugins API release

I am automating releases for our Claude Enterprise plugins with the Python SDK and an Enterprise Admin API key that can read and write plugins. The core of the job uploads a version (an unchangeable snapshot of the plugin's files) and then checks what members are served.

```python
client = anthropic.Anthropic()
plugin_id = "plugin_01Hq3vX8kZcN2mB7pR4tY9wL"

with open("dist/sales-toolkit.zip", "rb") as archive:
    version = client.organization.plugins.versions.create(
        plugin_id,
        files=[archive],
        release_notes="Adds the call-prep command.",
    )

plugin = client.organization.plugins.retrieve(plugin_id)
print(version.manifest_version, plugin.served_version_id == version.id)
```

**09:40, `400` on upload.** There are two plugin-specific causes to check. One is a plugin whose marketplace is synchronized from Git, where the change belongs in the repository. Ours is `manual`, so I checked the other: the build had changed the manifest `name`, which must match the plugin's `name`. Restoring it cleared the error.

**10:15, success, but the comparison printed `False`.** The plugin is unpinned, so I expected the upload to be served. That is the normal result, with a rare exception: the version can be stored unserved, which can happen while a version saved in claude.ai awaits its scan. Setting `served_version_id` to `version.id` would serve my build. It would also pin the plugin, which cannot be undone and stops later uploads from being served automatically, so I took that decision to the team.

**11:05, lookups failing.** To review the build I requested `/v1/organizations/plugins/{plugin_id}/versions/{version}/content` with `latest` and got `400`. That literal works only on endpoints that explicitly accept it, and otherwise `{version}` needs the `pluginver_` prefix. My next try used a prefixed ID copied from another plugin's log and got `404`, the status for an ID that is not a version of this plugin. Passing `version.id` worked.